On an `inference_hooks_request_failed_open` activity in the Claude Compliance API (`GET /v1/compliance/activities`), `event` is set to `"file"` for an uploaded file that went ahead without an Inference hooks verdict. An absent `event` means the request's prompt or its tool calls. The `request_id` field is Anthropic's identifier for the request that proceeded uninspected. When a call to the organization's Inference hooks endpoint was made for the request, that call carried this value as `request_id`.